A learning and development specialist has been told to get colleagues using a new AI tool as a habit. One training session did not stick, so she wants recurring practices that another company has tried.

Canto used three when it rolled out Claude, according to CEO Wain Kellum in Anthropic's customer story. First, Canto's People team launched a program called AI FYI. It pushed out weekly enablement, created space for live share-outs, and built a Slack community where team members share AI learnings, successes, and failures as they experiment. Second, Canto asked every manager to include a touchpoint on Claude in their weekly 1:1s, the one-on-one meetings with team members. Third, it integrated AI goal setting into its twice-yearly performance cycle. The story says adoption at Canto spread through managers and shared wins.